When logging a call, the call-prep skill in the Common Room plugin pulls out what happened and attaches a quote or timestamp to each item. It extracts the meeting type, each attendee's role (only when the transcript, recording or notes show it), product feedback and feature requests, objections, commitments with owners and dates, and the next meeting if one was booked.